After a big refactor, Owen, a backend developer at a nonprofit, sits down to revise the notes his team keeps for Claude. Several folders have moved, and he wants rules for editing well.

The templates reference of the claude-md-improver skill, in Anthropic's claude-md-management plugin, sets four principles for updating any CLAUDE.md, the file that holds project memory for Claude:

1. **Be specific**: use actual file paths and real commands from this project.
2. **Be current**: verify information against the actual codebase.
3. **Be brief**: keep to one line per concept when possible.
4. **Be useful**: ask, "Would this help a new Claude session understand the project?"

Owen opens the repository beside the file and confirms that each listed path still exists. He replaces vague phrases with the real commands, shortens long explanations to single lines, and drops any line that would not help a fresh session understand the project.